`statuses[]` filters the Claude API's List Invites endpoint (`GET /v1/organizations/invites`, beta organization API) by invite status. Its allowed values are `accepted`, `expired` and `pending`. It may be repeated, in which case the values are OR'ed together. Leaving it out returns `pending`, `accepted` and `expired` invites alike. The following request returns pending or expired invites:

```bash
curl -G https://api.anthropic.com/v1/organizations/invites \
    -d 'statuses[]=pending' \
    -d 'statuses[]=expired' \
    -H 'anthropic-version: 2026-10-21' \
    -H "Authorization: Bearer $ANTHROPIC_API_KEY"
```